**Branching rules in the "Smart deployment workflow" example**

The "Smart deployment workflow" slash command, the conditional branching example in `advanced-workflows.md` from Anthropic's plugin-dev command-development skill for Claude Code, checks three conditions: the git branch, the test result, and the environment passed as `$1`.

```markdown
1. Branch status:
   - If main/master: Require approval
   - If feature branch: Warning about target
   - If hotfix: Fast-track process

2. Tests:
   !`npm test`
   - If tests fail: STOP - fix tests first
   - If tests pass: Continue

3. Environment:
   - If $1 = 'production': Extra validation
   - If $1 = 'staging': Standard process
   - If $1 = 'dev': Minimal checks
```